**`ANTHROPIC_WORKSPACE_ID=wrkspc_...` overrides the default workspace**

`ANTHROPIC_WORKSPACE_ID` takes a workspace ID of the form `wrkspc_...` and points the MCP tunnel setup component at that workspace. Without it, the component uses the organization's default workspace. Set it whenever the federation rule used for programmatic access is scoped to some other workspace:

```bash
export ANTHROPIC_WORKSPACE_ID=wrkspc_...
```

The choice also fixes placement, because a tunnel that setup creates automatically is created in that workspace. This applies to the Docker Compose install of MCP tunnels on Claude Platform, which is in research preview.